Looking for a gift idea, searching for a gadget, or asking what Gadget Flow has are requests that one skill in the Gadget Flow plugin for Claude is meant to handle. Searching for products is only part of its job, since it also reads Gadget Flow reviews, blog guides and product pages. In the Claude marketplace listing, this skill goes by the name find-gadgets.